**Given an artifact version, can I trace it back to the conversation it came from?**

Yes. Request the version's metadata from the Claude API compliance endpoint `GET /v1/compliance/apps/artifacts/{artifact_version_id}` and read `claude_chat_id`. That field is a string identifying the chat the artifact belongs to. Unlike `title` and `artifact_type`, which can each be null in the same response, `claude_chat_id` is typed as a plain string. Because it arrives with the metadata, you can link an artifact version to its chat without fetching the artifact text from the sibling `/content` endpoint. The path takes a version ID such as `claude_artifact_version_abc123`.